An app that receives Zoom RTMS media from meetings, webinars and Video SDK sessions needs to handle only one product difference: the names of the webhook events. Everything else in the protocol is the same, according to the Zoom plugin's RTMS SDK Quickstart. Meetings and webinars are identified by `meeting_uuid` and Video SDK sessions by `session_id`, and the `@zoom/rtms` SDK takes either one through the same call, `client.join(payload)`.

```javascript
const RTMS_EVENTS = ["meeting.rtms_started", "webinar.rtms_started", "session.rtms_started"];

rtms.onWebhookEvent(({ event, payload }) => {
  if (!RTMS_EVENTS.includes(event)) return;
  const client = new rtms.Client();
  client.join(payload);
});
```